Kwame oversees several construction programs and reviews them at the portfolio level in Asana, not task by task. He wonders whether connecting Claude to Asana would give him anything above individual to-do items. The Asana connector for Claude, found in the Claude marketplace, names tools for this level of work. Three of them concern portfolios:

- `get_portfolio`
- `get_portfolios`
- `get_items_for_portfolio`

It also lists one status tool, `get_status_overview`. All four names start with `get_`, and the singular `get_portfolio` and plural `get_portfolios` appear as separate tools. They belong to a connector whose listing describes access to Asana's Work Graph directly from Claude to search, create, update, and track tasks, projects, and goals.